# How to Prepare Claude Cowork for a Voice of Customer Brief

These steps set up Claude Cowork to turn customer feedback into a one-page Voice of Customer (VoC) brief for roadmap review.

**1. Connect your tools.** Add a connector for each tool you want Claude to use. You control the permissions and access. Zendesk is added as a custom connector and lets Claude read support tickets and their tags, so the product team hears customers verbatim. Google Drive is an optional connector.

**2. Collect the files.** Drag your sources into one folder on your machine. A second-quarter folder named `Product / voc-q2` might hold:

```
nps-verbatims-q2.csv
zendesk-export-feedback.csv
sales-call-snippets.md
interview-01-ops-lead.docx
```

**3. Set the working folder.** Point Claude at that folder. Claude reads the files from it and writes the finished brief back to the same place.

**4. Create a project if the job recurs.** When you run the synthesis every quarter, make a project from the folder so that your sources, instructions and memory stay attached.

**5. Send the prompt.**

```
Read this folder plus the #product-feedback Slack channel and the open Zendesk tickets tagged feedback. Cluster everything into 5 to 7 themes, count how often each shows up and how severe it is, pull the best verbatim for each, flag which map to a Linear roadmap item versus net-new, and write a one-page Voice of Customer brief for roadmap review.
```

The prompt combines the exported files in the folder with live sources, which here are the Slack channel and the open Zendesk tickets tagged feedback.